**Side by side: `max_uses` and `max_tokens` in the advisor tool**

With the Claude API advisor tool (beta, server-side), an executor model, which is the request's top-level `model`, consults a more capable advisor model while it generates. The tool definition has three optional fields. One, `caching`, enables caching of the advisor's prompt. The other two are limits that measure different things.

```json
{
  "type": "advisor_20260301",
  "name": "advisor",
  "model": "claude-opus-5-5",
  "max_uses": 4,
  "max_tokens": 3000
}
```

| | `max_uses` | `max_tokens` |
|---|---|---|
| Measures | Advisor consultations | Advisor output, thinking plus text |
| Scope | One request | One advisor call |
| Sign that the limit applied | Error object as the result block's `content` | `stop_reason: "max_tokens"` on the result block |

**Counting consultations.** The definition above allows four consultations per request. Going beyond that number turns the `content` of the `advisor_tool_result` block into an error object:

```json
{"type": "advisor_tool_result_error", "error_code": "max_uses_exceeded"}
```

That object is one member of the block's content union, meaning one of the shapes `content` can take, so code that reads the block should expect it.

**Counting tokens.** The 3000-token bound applies afresh to each call, and the advisor's thinking draws on it just as the visible text does. The advisor is told about the bound: the server places a block stating the remaining token budget in the advisor's prompt, so that it shapes its output toward the cap. If a call does reach the cap, the result block reports `stop_reason: "max_tokens"`, and the advice passed to the executor has a truncation note added at its end.